Five tool names appear on one plugin's page in the Claude marketplace. Three of them contain the word "session": `create_analysis_session`, `send_session_message` and `get_session_updates`. The remaining two are `check_connectivity`, which comes first in the list, and `create_dashboard`, which comes last. Together they make up the tool list of ThoughtSpot Spotter, the plugin from ThoughtSpot whose tagline is "Your AI data analyst, from question to trusted insights."